**A text box with no length limit in front of the Claude API**

One user pastes two sentences into a chat box and the next pastes an entire log file. Without a check, the input cost of each Claude API request is set by whatever arrives. The remedy is to learn the size in tokens before the payload goes to the model, and then to cut it down, condense it into a summary, or send it through the Files API if it is too large. The tool for that first measurement is the token-counting endpoint.